**Worked example: a team snapshot in Common Room's manager-report skill**

A sales manager asks, "How's my team doing?" and names no dates. The manager-report skill in the Common Room plugin sets the window to the last full week, Monday to Monday, because managers think in weeks. That is a calendar period, so Claude passes the user's zone as `time.timeZone` and sends `start` and `end` with the zone's offset at each edge. The end is exclusive, and the two offsets can differ if a daylight-saving change falls between them. A rolling window would instead use `range`, such as `P7D` or `P30D`, and no window can exceed one year.

The queries go to `commonroom_query_analytics`, which returns small server-side totals. The skill forbids counting by paging through action rows.

1. Context comes first: `actions` by `["rep","week"]` over the last 8 weeks, the current partial week included. Claude reads it before flagging anyone.
2. Next are `contactsResearched`, `recordsActioned`, `tasksMarkedDone` and `tasksDisqualified` by `["rep"]`. Every rep is listed with `lastActiveAt`, the latest page view, and `lastActionedAt`, the latest action. Neither is limited to the window.
3. Sequence sends use `records` by `["rep"]` with `filters.repMetrics: ["recordsAddedToSep"]` and `sepDestinations` set to the sequence destinations. The result counts distinct contacts, so it is lower than an `actions` count.
4. `tasksOpen` by `["rep"]` runs twice, with `time.asOf` set to today and to a week ago.
5. Steps 2 and 3 are repeated for the previous period.

The manager receives one table, with reps in alphabetical order, followed by two or three sentences about the team.